**`max_tokens: 0` as a cache refresh for held wait calls**

`max_tokens: 0` has a specific use with async tools on the Claude Messages API. While your application leaves Claude's wait call unanswered, no request is open, and a wait longer than the prompt cache's lifetime loses the cache. Resending the previous request with `max_tokens: 0` before expiry keeps it. "Previous" means the request to which Claude responded by calling the wait tool. Some requests can't use `max_tokens: 0`, so confirm in the prompt caching documentation that yours can.